The `unexpected tool_use_id` error can appear when a Claude Messages API conversation with async tools (tools run in the background) is sent again after a tool error ended the loop. That crash costs the program Claude's response and any late results it was about to send, and the calls those results belong to stay `running`. To prevent it, answer the call with a `failed` result whenever a quick tool fails or a slow tool can't start. In Python, where `call` is the `tool_use` block:

```python
{
    "type": "tool_result",
    "tool_use_id": call.id,
    "content": "api: the test run could not start.",
    "status": "failed",
}
```